**Reject the request or drop the block?**

When content ahead of a thinking block has changed, the block fails the Claude API's prefix check, and an application using Claude Fable 5.1 can pick the consequence. One choice is a 400 error that rejects the whole request, selected with the value `"error"`. The other has the API drop the invalid blocks, selected with `"drop_block"`. Neither value is available without the beta header `thinking-binding-controls-2026-08-01`. The field that takes these values is `prefix_mismatch_behavior`, and its full path is `thinking.block_binding.prefix_mismatch_behavior`.